Lucía maintains a budgeting assistant and validates each saved turn before sending the history again. Her validator rejects one record because the printed output of a Python run is missing and an unreadable string sits where she expected it. The record is valid. In the beta Claude Messages API, a `code_execution_tool_result` block can contain an `encrypted_code_execution_result`: the output and exit code of Python code that Claude ran with the code execution tool, with standard output in encrypted form, sent back in a later request. It has `encrypted_stdout` in place of `stdout`, along with `stderr`, `return_code` and a `content` array of `code_execution_output` entries that each carry a `file_id`.

```json
{
  "type": "encrypted_code_execution_result",
  "encrypted_stdout": "<encrypted standard output>",
  "stderr": "",
  "return_code": 0,
  "content": [
    {"type": "code_execution_output", "file_id": "<file id>"}
  ]
}
```

Her validator should accept this type next to the plain `code_execution_result`.